**A 30-second wait during a first evaluation**

A pause of 30 or more seconds while a prompt evaluation works through a full dataset is within expectations, and that figure applies even when the model is Claude Haiku. Some patience is needed on the first run, before any optimization has been applied. The timing comes from Claude Academy's "Claude with Amazon Bedrock" course and describes its Python evaluation pipeline, where a loop in `run_eval` handles the test cases in turn:

```python
    for test_case in dataset:
        result = run_test_case(test_case)
        results.append(result)
```